**Troubleshooting: HTTP 409 from Update Workspace**

*Symptom.* A POST to `/v1/organizations/workspaces/{workspace_id}`, the Claude API's beta Update Workspace endpoint, comes back with status 409.

*First step.* Read `error.details.error_code` in the response body, which is where this endpoint puts its own error codes. Three of them use status 409: `external_key_changed`, `storage_changed_concurrently` and `workspace_changed_concurrently`. A failed call can also be one of the Claude API's general HTTP errors, which every method can return.

*If the code is `storage_changed_concurrently`.* While your request was running, a different request changed the same storage setting. Your request did not overwrite it, and the setting stands as it is. Read the Workspace to see its current state, and send the request again if you still want your change.

*If the code is `workspace_changed_concurrently`.* Some other request changed the Workspace, so yours left one setting untouched, and the error names that setting in `field`. Other parts of your request may have taken effect: the error's `message` says which of your other changes are in place. Check `message` before assuming that nothing happened. The recovery is the same as above, which is to read the Workspace and resend the request if the change is still wanted.

*If the code is `external_key_changed`.* This is the third 409 code. Its name refers to the Workspace's external key, the customer-managed encryption key configuration set through `external_key_id`. That field is write-once: a key attached to a Workspace cannot be detached or replaced.